**The SDK's final message in Resumable Messages**

The final message is the object that the SDK returns after a stream finishes; in Python it comes from `stream.get_final_message()`. For Resumable Messages (beta, Claude API), it has the same fields as a response without streaming, so SDK users read it instead of assembling stream events. Each request should still be streamed, as other long requests are. Code that builds the response from raw events has one more duty: any block that closes with `incomplete: true` stays out of `content`.

```python
from anthropic import Anthropic

client = Anthropic()

with client.beta.messages.stream(
    model="claude-opus-5-6",
    max_tokens=32768,
    messages=[{"role": "user", "content": "Write a 20,000-word guide to B-trees."}],
    resumption={"type": "enabled"},
    betas=["resumption-2026-10-08"],
) as stream:
    message = stream.get_final_message()
```